The CAIS citation form in Anthropic's Claude for Financial Advisors plugin follows any value that Claude fills from a sentence or row carrying a bracketed number in an answer from CAISey, CAIS's assistant. It gives every page the citation lists:

```
[CAIS citation cite_0f3a9b27: Harbor Point Credit Fund - Offering Package.pdf, page 12]
```

A value from a sentence with no number carries no citation. A document that carries the citation may shorten the file name, but it never drops CAIS's name, the citation id or the page, which tell a reader which system to check the value against, and where.